**Decision Guide: Choosing a Route After a `demand-received` Triage**

This guide is for counsel who have run the `demand-received` skill, part of the litigation-legal plugin in Anthropic's claude-for-legal repository, on an inbound demand letter.

**How far can the merit rating be relied on?** Use it as a read for triage. The skill does not decide merit definitively, and it places a formal merit opinion with outside counsel or more thorough analysis.

**Which routes are available?** Step 7 of the workflow, called Hand off, offers four. You can create a matter, counter-respond with an outbound demand, link the letter to an existing matter, or leave it standalone. The skill has Claude route the letter on the basis of its recommendation together with your confirmation.

**What happens if the letter belongs with a matter already in the portfolio?** Choose the link route. Claude is instructed to update that matter's `related_matters` in `_log.yaml`, the file that logs the portfolio, and to append an event to the matter's `history.md`.

**How are the next steps presented?** The skill closes with a next-steps decision tree, following the `## Outputs` section of the plugin's CLAUDE.md. The tree starts from five default branches:

1. Draft the X
2. Escalate
3. Get more facts
4. Watch and wait
5. Something else

These defaults do not bind the output, since the skill tells Claude to customize the options to what the triage just produced. In the skill's words, "The tree is the output; the lawyer picks."